An old spreadsheet at a parking-payments firm still holds the launch prices for Claude Sonnet 5.5. The developer who maintains the firm's test-fixing agent uses it to estimate how much reusing repeated context saves, and the estimate looks a little low.

The stale cell is the cache-read price. With prompt caching, the earlier part of a prompt is metered as a cache read, so a cheaper read widens the gap between cached and uncached cost. Anthropic's caching factor, which divides uncached token cost by metered cost, shows the effect on a 478-problem SWE-bench Pro subset. For Claude Sonnet 5.5 at `high` effort, the factor is 2.8 at the launch price of $0.20 USD per million tokens and 3.1 at $0.10 USD per million tokens.

The fix is to enter $0.10 USD for Claude Sonnet 5.5 and give every other model its own cell, since cache-read prices differ by model.